The API key option of the standard Anthropic SDK client carries the bearer token when that client calls Claude on Amazon Bedrock's `bedrock-mantle` endpoint. Bearer tokens are the only authentication on this path, and SigV4 isn't supported.

| Language | Standard client | Option for the token |
| --- | --- | --- |
| Python | `Anthropic` | `api_key` |
| TypeScript | `Anthropic` | `apiKey` |
| Go | `anthropic.NewClient()` | `option.WithAPIKey()` |
| Java | `AnthropicOkHttpClient.builder()` | `.apiKey()` |
| C# | `AnthropicClient` | `ApiKey` |
| PHP | `Anthropic\Client` | `apiKey` |
| Ruby | `Anthropic::Client` | `api_key` |
| Rust | `Client::builder()` | `.api_key()` |